**Our customers' admins keep asking whether every employee really has to click through an OAuth consent screen to use our Claude connector. Is there a way around that?**

Yes. Enterprise Managed Auth (EMA) for Claude connectors exists for this case. It lets an organization connect its users to your MCP server without sending each person through an OAuth consent screen. An administrator sets it up, and after that Claude connects the organization's users to your connector automatically. Claude calls the feature auto-connect.

EMA is available on Claude Team and Enterprise plans, so it covers customers on those plans. Supporting it takes work on your side too: your authorization server has to accept and validate the signed identity assertion that Claude presents in place of the interactive OAuth flow.